**Runbook review: credential steps for an MCP tunnel ID correction**

These comments review a draft runbook for Claude Enterprise MCP tunnel installs that stored the wrong tunnel ID.

**Draft: "On Helm, create a new connect token Secret."** Two steps are missing. Beforehand, record the name held in `tunnel.connectTokenSecret`. Afterward, set that value to the name `kubectl` prints. The token is read with `read -rs TOKEN` and piped into:

```bash
kubectl -n mcp-tunnel create secret generic "tunnel-connect-$(date +%Y%m%d%H%M)" \
  --from-file=connect-token=/dev/stdin
```

**Draft: "On Docker Compose, copy the token into `data/`."** Be exact. From the deployment directory, pipe the token into the first command, then expect the second to show a nonzero size and the current time:

```bash
sudo install -m 0400 -o 65532 -g 65532 /dev/stdin data/connect-token
sudo ls -l data/connect-token
```

**Draft: "If we supplied the certificate authority (CA), add it."** For a self-supplied CA or server certificate, the Owner adds the CA only when the correct tunnel's page lacks it. If the page shows it revoked, it must not be added. Replace the revoked CA, and use the old fingerprint in revoking the unused credentials.

**Draft: "Create `tunnel-setup` on Helm."** This belongs to the branch where the setup component created the CA. First run `kubectl -n mcp-tunnel delete secret tunnel-setup --ignore-not-found`. Then pipe the Owner's setup token into `kubectl -n mcp-tunnel create secret generic tunnel-setup --from-file=setup-token=/dev/stdin` and look for `secret/tunnel-setup created`.

**Draft omits Argo CD.** Add an opening step: disable automated sync before editing, since it deploys every edit at once, then record `setup.skip` and change it to `false`.